**Q: Why did Anthropic bother building context editing and a memory tool? What was actually going wrong?**

The problem Anthropic described in its September 29, 2025 announcement was that production agents often exhaust their effective context windows. As agents take on more complex tasks, they generate more tool results, and those results use up the window. Developers were then stuck with two poor options: cut the agent's transcript, or accept degraded performance.

Context management on the Claude Developer Platform was Anthropic's response, and it has two parts. Context editing removes stale tool calls and results so that only relevant data stays in context. The memory tool, a file-based store outside the window, preserves valuable insights across sessions.